A key or storage requirement in **Policy for new workspaces** has a prerequisite. In Enterprise Frontier Safeguards (EFS), a beta feature of Claude Platform, you register the customer-managed key or add the customer-owned bucket first, and only then make the policy require it. Reversing the order leaves everyone in the organization unable to create a workspace that keeps Sealed Safety Data, which is the prompts, responses and model reasoning that Anthropic stores encrypted in its own format.